The last time Roberto, a youth football coach, let a volunteer tidy his Google Drive, he got no account of what had changed and spent an evening hunting for the fixtures list. He wants the cleanup done again, this time with a record.

Claude in Chrome, the browser extension for paid Claude subscribers, reports back after organizing a Drive. It states what it organized, what it moved, and what needs the user's decision before going further. A report can list the new folders with file counts and contents, followed by items for review: sets of duplicates, old files to consider archiving, and files it could not categorize, such as a blank document or a scan whose content it can't determine. Roberto reads the report, then tells Claude how to handle each open item.